**When the repository alone is not enough for the task**

An agent working on a cloned GitHub repository sometimes needs a file that is not checked in, or a tool that the GitHub MCP server does not supply. Claude Managed Agents (beta) covers each case. Extra files can be mounted in the same sandbox as the repositories. Extra tools come from connecting further MCP servers through the MCP connector.